The Meeting SDK signature is a JWT that a backend server generates so that a web app built on the Zoom Meeting SDK for Web can join a meeting. It encodes six values: `sdkKey` (or `clientId` for newer apps), `meetingNumber`, `role`, `iat`, `exp` and `tokenExp`. A `role` of 0 means participant and 1 means host. The `iat` value is the issued-at timestamp, `exp` is the expiration timestamp, and `tokenExp` is the token expiration. The `zoom-meeting-sdk-web` skill, in the partner-built Zoom plugin of Anthropic's knowledge-work-plugins repository, lists these fields.